Reusing one domain list for both web tools in Claude Managed Agents breaks when an entry looks like `example.com/blog`. The search tool can take that path suffix and the fetch tool cannot. Even for search, a suffix must avoid spaces and the characters `?`, `#`, `$`, `,`, `|`, `^` and `!`, and the provider matches it as a URL pattern, which is why hostnames without a path are recommended. In short, paths are permitted only in the domain lists of `web_search`, never in those of `web_fetch`.